**Checklist: changing cost controls while a Claude API task is in progress**

Several cost levers on the Claude API act on a conversation that is already running. Each one has a correct place in the request, and for two of them the wrong place invalidates the prompt cache, which is the stored prefix of a prompt that later requests reuse.

**Effort**
- Effort scales thinking and tool-call depth on models that expose the parameter. Changing the top-level setting, `output_config.effort`, in mid-session invalidates the cache.
- To move effort between user turns, use the per-message form of effort, which leaves the cached prefix intact. Confirm first that the form is accepted where the application runs.
- Reach for this lever when an effort sweep (the same sample requests run at each level) came out mixed. Routine turns then stay at the lower setting, and only the demanding turns get the higher one.

**Task budget**
- A task budget is a token allowance that the model sees and paces itself against. It is in beta and is not available on every current model.
- Send it once, with the first request of the task. Revising it partway through invalidates the cache.

**Elapsed time**
- When wall-clock time matters, tell Claude so and show it how long the task has been running. Anthropic's published runs that did this ended sooner and cost less per task, and their scores dropped slightly.
- Deliver the clock as a new message placed after the newest user message. On a model that accepts a mid-conversation system message, use one for this purpose.
- Never rewrite `system` to update the clock.

**Before shipping**
- All three levers trade capability for cost. Test them on the project's eval, one change at a time.